**Will a leftover `fast-mode-2026-02-01` header break anything?**

*Our shared HTTP client adds it to all Messages API calls from the Claude Opus 5 days. Removing it means touching another team's library.*

Leave it if that's easier. On the Claude API, Messages API requests use fast mode on Claude Fable 5.2 without that beta header, and requests that include it continue to work.

The `speed: "fast"` setting is the part to check. Retain it only when fast mode is available for the model you are moving to, and remove it in Claude Managed Agents. If it stays, redo your cost baseline at fast mode prices: $16 USD per million input tokens and $80 USD per million output tokens on Claude Fable 5.2, versus $10 USD and $50 USD on Claude Opus 5.